Freelance developer Marek read about Claude leaving review comments on GitHub pull requests, then discovered that his plan doesn't include that service. He had been pasting diffs into a chat window by hand to get a second opinion before pushing client work.

The GitHub feature he read about is Code Review, a managed service that a Claude organization turns on for its repositories. Without it on his plan, Marek can still have Claude review his branch locally. In a Claude Code session, he runs this command:

```text
/code-review
```

Claude then reviews the branch from within that Claude Code session. The `/code-review` command replaces his copy-and-paste routine and remains an option on a plan that lacks the managed Code Review service.